**New here, sorry! My Mac account can't modify the Claude Science desktop app, which opens in its own window, and it never seemed to update itself. Was it broken?**

That's the designed behavior. When a member's account can't write to the app or to its folder, Claude Science in its own window skips the background check for updates. A manual route remains: choose **Claude Science > Check for App Updates…**, and macOS asks for an administrator's password before installing. Bear in mind that the standalone desktop app has closed. Access ended on December 16, 2026, or January 8, 2027 for Enterprise, and Claude Science is now in Claude.